ip-eou-investigation is a skill in Patsnap's Patsnap IP Plugin, intended for looking for third-party products that may use the user's own patents. It works through several tasks: finding the relevant patents, explaining their key claim features, researching competing products, and mapping the evidence into a comparison. The plugin that contains it is listed in the Claude plugin marketplace.